A data engineer at a publishing house keeps a spreadsheet in which teammates note each time they fetch a stored file's contents through the Claude API. He wants to learn which files are still in use, but half the team forgets to fill it in.

The Claude Compliance API activity feed replaces the spreadsheet. Whenever file content is downloaded via `GET /v1/files/{file_id}/content`, an activity of type `platform_file_content_downloaded` is logged. It is returned by `GET /v1/compliance/activities` as a `PlatformFileContentDownloaded` object, whose `file_id` field is the tagged ID of the downloaded file.

```
GET /v1/compliance/activities?activity_types[]=platform_file_content_downloaded
```

Grouping the results by `file_id` shows which files were fetched. The `activity_types[]` filter cannot be combined with `exclude_activity_types[]`, and he should keep paging until `has_more` is `false`.